**Sorting the text editor tool's version strings**

*Searching our repos turned up several different `text_editor_…` type strings for Claude's file editing tool. How many versions exist, and in what order?*

Four versions appear in the change log of the text editor tool, the Anthropic-defined tool that lets Claude view and modify text files. From oldest to newest:

1. `text_editor_20241022`, dated October 22, 2024
2. `text_editor_20250124`, dated March 13, 2025
3. `text_editor_20250429`, dated April 29, 2025
4. `text_editor_20250728`, dated July 28, 2025

Three of the strings carry the same date as their log entry. The second is the exception: its entry is dated March 13, 2025, when standalone documentation for the tool was introduced. Sorting the strings by their numeric suffix still gives the correct order.